# Which switch do you need? A decision guide for Claude Code 2.1.330

Claude Code is Anthropic's agentic coding tool. Many behaviors in version 2.1.330 come with a setting or environment variable that changes them.

**If the short sign-in link shows an error, or a script reads values from it,** set `CLAUDE_CODE_FULL_SIGN_IN_LINK=1` to print the full link. The release made the claude.ai link shown by `/login`, `claude auth login` and `claude setup-token` much shorter.

**If you don't want charts to appear by themselves,** turn automatic charts off in `/config`. They come from easel, a built-in mod that draws charts on request and beneath MCP metrics results. It works on macOS and Linux, on Pro and Max and, where available, on Team and Enterprise.

**If you want the full system prompt on any model,** set `CLAUDE_CODE_SIMPLE_SYSTEM_PROMPT=0`. Unrecognized model names containing "sonnet" or "haiku" now get the shorter prompt, as other unrecognized names do.

**If a self-hosted runner transcript is missing a file diff,** set `bashEditDiffEnabled` to true in managed settings. Bash commands there skip the diff when nothing needs it, and this setting yields every diff.

**If you work in the VS Code extension,** three new settings apply:

- Turn off `claudeCode.escapeStopsClaude` so that Escape does not stop Claude.
- Use `claudeCode.pinPrompt` to let your message scroll away instead of staying pinned.
- Use `claudeCode.contextUsageThreshold` to control when the context indicator shows.

The extension also gained `/fork`, which forks a conversation after its last reply, and `/workflows`, which opens the agent map with running workflows.